`inferenceCredential` is a `credentialKind` value for `allowedPluginMarketplaces` (beta), the setting for admin-configured plugin marketplaces in third-party (3P) deployments of Claude Desktop. Version 1.32352.0 (2026-08-17) added it:

```
credentialKind: "inferenceCredential"
```

With this value, a `url` marketplace (a hosted `marketplace.json`) on the organization's inference gateway was fetched with the same credential the app already used for inference.